**Why usage appears under an old or empty tag value**

Usage in a Claude report can be listed under an outdated tag value, or under none. Timing is the first thing to rule out: after a recent change, wait and look at the report again. If nothing changed lately, the project may have been upgraded, the usage may not belong to any project, or it may predate the tag. These explanations apply to project tags, the Admin API beta feature.